**Read-only context from an MCP server**

Some information is needed only as background for a model: the contents of a file, the schema of a database, the documentation of an API. An AI application may want to retrieve a document, consult a knowledge base or read a calendar without changing anything. The Model Context Protocol (MCP) covers this passive, read-only access with a server feature that the application controls, rather than the model or the user. That feature is called a resource.